Reusing one profile across an entire product can look convenient when that product bundles both kinds of offering, promptable and non-promptable. Under the Enterprise Frontier Safeguards (EFS) requirements, that shortcut isn't allowed for the promptable part. On Claude Platform, the non-promptable offering's end customers may be covered together, apart from those who must be eligible, but requests from the promptable offering must be kept off the shared user profile.